Marketing team leaders who are rebuilding how their team works are the stated audience for one of the plugins in the Claude marketplace on claude.com. Its skills deal with team-level questions such as campaign planning, content production and keeping customers. That plugin is called Kowalah, and its listing is at claude.com/marketplace/plugins/kowalah.